**MCP tool input schemas in self-hosted Claude Managed Agents 0.20.0**

MCP tool input schemas, the definitions of the input that each MCP tool accepts, can take more room in self-hosted Claude Managed Agents 0.20.0. Each model request can carry up to 256 KiB more of them, so MCP tools can cost more after an upgrade from 0.18.0. Size also carries a risk beyond cost: a request that overflows the context window ends the session. Enable only the MCP tools that an agent needs.